**Availability of `always_awake` and `thread` in the Claude Tag API**

`always_awake` and `thread` are two of the four reply modes in the Claude Tag API, a beta for Claude Enterprise organizations only. A reply mode sets how Claude takes part in a Slack channel. Under `always_awake`, Claude replies when it can help and doesn't stop reading the channel on its own, but the mode might not be available in a given channel. Under `thread`, Claude starts a session in a thread under each new top-level message from a workspace member, with some exceptions, and the mode might not be available to an organization at all.